`create_message_with_fast_fallback` is an example Python helper for Claude fast mode that calls the Messages API with SDK retries off. On `anthropic.RateLimitError`, it removes a `"fast"` speed and tries again, or re-raises if the request was not fast. Status errors below 500 are re-raised. Remaining status errors and connection errors are resent while attempts remain, starting from `max_attempts=3`.

```python
client = anthropic.Anthropic()


def create_message_with_fast_fallback(max_retries=0, max_attempts=3, **params):
    try:
        return client.with_options(max_retries=max_retries).messages.create(**params)
    except anthropic.RateLimitError:
        if params.get("speed") == "fast":
            del params["speed"]
            return create_message_with_fast_fallback(max_retries=max_retries, **params)
        raise
    except (
        anthropic.APIStatusError,
        anthropic.APIConnectionError,
    ) as error:
        if isinstance(error, anthropic.APIStatusError) and error.status_code < 500:
            raise
        if max_attempts > 1:
            return create_message_with_fast_fallback(
                max_retries=max_retries, max_attempts=max_attempts - 1, **params
            )
        raise
```